A growth analyst at a fitness app company is tired of campaigns ending with arguments about whether they worked. She wants the numbers agreed in advance.

The Success Metrics section of the brief from the campaign-plan skill in Anthropic's Marketing plugin defines KPIs (key performance indicators) aligned to the campaign objective. It names one primary KPI with a target number and 3-5 secondary KPIs. It also explains how each metric will be tracked and recommends a reporting cadence.

One instruction depends on her setup. If a product analytics tool is connected, which the skill refers to with the placeholder `~~product analytics`, it tells Claude to reference any available historical performance benchmarks to inform the targets. With such a connection, her targets can draw on past results. The skill points users to CONNECTORS.md for unfamiliar placeholders or to check which tools are connected.